**I noticed the Cloudglue plugin is marked "Verified" in the Claude marketplace. I'm new to this, but I assume it means Anthropic confirmed who the developer is. Have I got that right?**

That reading is correct. "Verified" is the developer tier shown on the Claude marketplace listing for Cloudglue, the video analysis, search and data extraction plugin made by Aviary Inc. The marketplace defines the tier this way: "Verified plugins come from developers whose identity Anthropic has verified." The definition is about the identity of the developer behind a plugin. For Cloudglue, the listing names Aviary Inc. as the maker and gives the developer tier as Verified.